Sometimes the keys of the JSON you want from Claude cannot be listed in advance, as with traits pulled from a free-text character description. Tool use still works in that case. Leave the properties out of the tool's schema and move the instructions about what to supply into the prompt. The Claude Cookbook recipe on extracting structured JSON with tool use (April 3, 2024) handles unknown keys this way in Python, with an open-ended schema built on `additionalProperties`:

```python
"input_schema": {"type": "object", "additionalProperties": True}
```